Ifeoma administers her company's internal search tool. She has edited a helper script in a plugin and wants to see it return live results from the actual service before she trusts it.

The claude-tag-plugins repository, Anthropic's collection of plugins that connect @claude to SaaS services, describes the method in CONTRIBUTING.md: export the relevant environment variables, then run the script directly. Its example uses the enterprise-search plugin:

```sh
export GLEAN_BASE_URL="https://your-company-be.glean.com"
export GLEAN_API_TOKEN="your-token"
enterprise-search/skills/enterprise-search/scripts/es_search.sh "test query"
```

The values shown for `GLEAN_BASE_URL` and `GLEAN_API_TOKEN` are placeholders, so Ifeoma replaces them with her company's own URL and token. She then calls `es_search.sh` by its path in the repository, with the query as its argument. For another plugin's script, the same pattern applies with the variables relevant to that service.